Developers writing a Model Context Protocol (MCP) server with two of the ten surveyed SDKs had to handle the resource-not-found error themselves, because the SDK supplied no code for it. In one, the choice was left to the implementor; in the other, no built-in handler existed. The first was the Ruby SDK and the second was the Swift SDK. This describes their state as recorded in MCP proposal SEP-2164, dated 2026-01-28.